**URLs from `navigate`, tabs and downloads**

`navigate`'s returned URL, each tab's URL and each download's URL reach Claude as your browser driver wrote them. The beta browser toolset in the Python and TypeScript SDKs doesn't parse them. It makes three adjustments: line breaks and other control characters become spaces, the ends are trimmed, and each URL is cut at 4,096 characters. Claude consequently sees the contents of a `data:` URL, the path in a `file:` URL, and any username or password that a URL contains.